`evaluation.type` and `evaluated_permission` answer separate questions about a tool call in Claude Managed Agents. The top-level `evaluated_permission` is the outcome of the permission check. The `type` inside the `evaluation` object names the policy that produced that outcome, such as `always_allow`, `always_ask` or `auto`. This excerpt from an `agent.tool_use` event shows a call paused for approval, with `always_ask` as the responsible policy:

```json
{
  "evaluated_permission": "ask",
  "evaluation": { "type": "always_ask" }
}
```

Most tool-use events include `evaluation`, but some do not.